**The `claude_code.tool_result` event in Claude Code telemetry**

`claude_code.tool_result` is an event that Claude Code exports over OpenTelemetry (OTel) when a tool completes execution. Its `event.name` attribute is `"tool_result"`. The event names the tool in `tool_name` and reports the outcome in `success`, which holds the string `"true"` or `"false"`. `duration_ms` gives the execution time in milliseconds. Two attributes measure size in bytes: `tool_input_size_bytes` for the JSON-serialized tool input and `tool_result_size_bytes` for the result. For MCP tools, `mcp_server_scope` identifies the MCP server scope. A rejected tool call doesn't produce this event.